The identity provider connection and the provisioning app are the two pieces that group sync in Claude Enterprise relies on. Claude reads groups from the identity provider (IdP), so with no configured connection there is no sync. The provisioning app is set up inside the identity provider and forms the IdP side of the sync; without it, groups don't push to Claude. Both are prerequisites that block group setup.